The Starburst MCP server is the server through which the Starburst plugin offers Claude a read-only SQL tool, `readOnlyQuery`. On the form of its output, the plugin's Claude marketplace listing says that the server works by "returning compact, structured results for effective AI agent workflows." The same listing names result-size limits among the controls that the server enforces, together with existing permissions and timeouts.